# Troubleshooting Claude Code on GitHub Enterprise Server

These entries cover Claude Code with a self-managed GitHub Enterprise Server (GHES) instance, which is supported on Team and Enterprise plans.

**The guided setup cannot complete its redirect.**
The guided setup generates a GitHub App manifest and redirects the Owner to the GHES instance to create the app in one click. Some environments block that redirect flow. Use the manual setup instead: in the GitHub Enterprise section of **Organization settings > Git providers**, select **Add manually** in place of **Set up automatically**.

**The instance has no Merge queues permission or no `merge_group` event.**
Create the GitHub App through the manual setup and omit both. Cloud sessions, Code Review, Claude Security, and plugin marketplaces all work without them.

**`/install-github-app` does not set up GitHub Actions for a GHES repository.**
That command works only with github.com. Claude Code GitHub Actions, which run Claude in your own CI infrastructure, are still supported on GHES, but the workflow has to be set up manually.

**Contribution metrics are missing for GHES work.**
This is expected. Contribution metrics require repositories hosted on github.com and are not supported for GHES. The analytics dashboard continues to show usage metrics for work done in GHES repositories.

**The GitHub MCP server does not work with the instance.**
The GitHub MCP server does not work with GHES instances, so it is unsupported for Claude Code with GHES.